**Excluding one Claude conversation from future models**

A single conversation can be kept out of the training of Anthropic's future models by deleting it from chat history, an option open to users of Claude's consumer plans (Free, Pro and Max). The protection looks forward only. If the conversation's data has entered a training run that is underway, or a model that Anthropic has finished training, it remains included there after the chat is deleted.